A comment on a shared document in Claude Docs can be turned into an edit that Claude carries out. Say a manager comments on a new hire's plan that something should be different. Claude can make that change in the doc itself when asked through a reply to the comment, provided the reply goes out with the Send to Claude option checked.